**Is Charlotte Agentic SOAR just fixed automation logic with a new name?**

No. Structured logic is only half of it. Charlotte Agentic SOAR, part of CrowdStrike Charlotte AI, combines security automation with agentic reasoning in order to orchestrate what the Claude Marketplace listing calls an "agentic security workforce". The listing assigns each half a job. Security automation brings precision, and its structured logic ensures consistency and control. Agentic reasoning brings adaptability: "mission-ready agents think, decide and act in real time for agility when it matters most." Within Charlotte AI, CrowdStrike's agentic security analyst, Agentic SOAR is the component for cross-platform orchestration and natural language interactivity.